The TomTom Maps MCP Server, available as a plugin in the Claude marketplace, has two geocoding tools. One is `tomtom-geocode` and the other is `tomtom-reverse-geocode`. They are the first two entries among the 15 tools in the plugin's listing, and geocoding is also named in the listing's short description of the plugin.